A screenwriting tool's outlining agent does good work alone, but its developer wants another model's opinion on story structure partway through a draft. His first thought is to add that model's ID to the agent's list of helpers.

Claude Managed Agents (beta) handles this with an advisor, a model that the session's primary thread consults mid-turn while the agent keeps doing the work itself. The primary thread is where the agent that the session runs reports its activity. The advisor is its own setting in the `multiagent` block and is not an entry in `subagents.predefined_agents`:

```json
{
  "multiagent": {
    "type": "multiagent_20261001",
    "advisor": { "type": "enabled", "model": "<model id>" }
  }
}
```

Only the primary thread can consult the advisor, and consultations are billed at the advisor model's rates. Advisor models and the `multiagent_20261001` type are not available on Amazon Bedrock.